A pull request for a knitting-pattern assistant adds three new declarations: one for a line of chat, one for what Claude sends back, and one for a yarn-calculator function that Claude may call. The author copied the field names from logged JSON.

These shapes already ship with the Claude TypeScript SDK, `@anthropic-ai/sdk`. Code should use the SDK's types for all API data structures and avoid redefining equivalent interfaces. The three declarations map to `Anthropic.MessageParam`, `Anthropic.Message` and `Anthropic.Tool`. A conversation history is an array of the first:

```typescript
import Anthropic from "@anthropic-ai/sdk";

const client = new Anthropic();
const messages: Anthropic.MessageParam[] = [
  { role: "user", content: "How much yarn does a child's scarf need?" },
];

const response = await client.messages.create({
  model: "claude-opus-5-6",
  max_tokens: 16000,
  messages: messages,
});
```

All of these types are reached through the default `Anthropic` import, so the pull request can delete its own declarations.